A sports-trivia bot only needs the first sentence of Claude's reply, so its read loop breaks out at the first period. The developer notices that the stream object is simply abandoned and wonders what that does to the next question.

The bot uses the SDK helper for message threads, the Claude API beta (header `message-threads-2026-08-12`) in which the server holds the conversation and each turn sends only new messages. The helper records a streamed response when the stream reaches the `message_stop` event, so the normal practice is to read all the way through. Code that quits sooner must end the stream, which frees the thread for the following turn:

- **Python:** exit the `with` block.
- **TypeScript:** exit the loop, or call `abort()`.
- **Go:** call `Close`.
- **Java, Ruby, PHP:** call `close()`.
- **C#:** dispose of the enumerator, which leaving `await foreach` does.